**Turn-scoped reminders in a client-side tool loop**

A turn-scoped reminder (`clear_at: "next_user_message"`, Claude Messages API beta, header `mid-conversation-system-clear-at-2026-08-21`) is cleared by the next `tool_result` message, so a client-side loop must append it again after each one. All of a round's results go in one user message, with reminders following it. A `user` message directly after the system message returns a 400 error. Claude Sonnet 5.5 might ignore a reminder that follows every tool result, so send it less often there.

```json
[
  { "role": "user", "content": [
    { "type": "tool_result", "tool_use_id": "toolu_02", "content": "..." },
    { "type": "tool_result", "tool_use_id": "toolu_03", "content": "..." }
  ] },
  { "role": "system", "clear_at": "next_user_message", "content": "Batch independent calls." }
]
```